**Q: How much does a jump from Claude Haiku 4.5 to Claude Sonnet 5.6 change things? I'm guessing just the rate.**

The rate is one part. Claude Sonnet 5.6 has a higher price per token than Claude Haiku 4.5, and the same text also produces about 30 percent more tokens, so both factors push the cost up.

Your Messages API requests probably need edits as well. Thinking is always on in Claude Sonnet 5.6, including for requests that never mention it. Four things return errors: thinking budgets, sampling parameters (`temperature`, `top_p`, `top_k`), prefill (ending `messages` with an assistant turn you started), and forced tool use (a tool choice of `any` or `tool`). Check your code for all four before changing the model ID.